Inside a video-editing app, Claude Fable 5.1 performs edits through one catch-all tool that takes an effect's name, while the system prompt lists the effects available. A user installs a color-grading pack mid-project, the list grows, and earlier reasoning is invalidated even though the `tools` array never changed.

The cause is where the names live. With preserved thinking, the Claude API checks each replayed `thinking` block against a record of the `system` prompt, tools and messages that produced it. When callable tools are named in the system prompt behind one generic dispatcher tool, adding or removing one is a system prompt edit. The reasoning after it is lost (`drop_block`) or the request fails (`error`).

The fix keeps the prompt fixed for the whole conversation and announces each change in an appended message, along the lines of "You can now call X" with the new effect's name.